**Q: My guard script exits 1 when it spots a bad command, like any failing script would. Claude Code ran the command anyway. Bug?**

That is the expected behavior, and it catches many people. In Claude Code hooks, exit code 1 does not block. The blocking error is exit code 2, which blocks on almost every event and feeds standard error back to Claude as context. Any other non-zero code, including 1, is non-blocking: standard error gets logged and Claude carries on. Change your script to this:

```bash
echo "Blocked: this command is not allowed." >&2
exit 2
```

There are exceptions. Notification and SessionStart ignore blocking entirely, and PostToolUse fires after the tool already ran, so put a command guard in PreToolUse.